**Q: Which source addresses does Anthropic use for identity federation and encryption key service calls? Same as for OpenTelemetry traces?**

Mostly the same. Anthropic's connections for identity federation, encryption key services, Claude Tag's connected services and OpenTelemetry trace deliveries all come from one of two outbound ranges, `160.79.104.0/21` or `153.61.216.0/21`. Any of these traffic types can use either range, so an IP allowlist needs both.

Trace deliveries have an exception. On Claude Platform on AWS, OpenTelemetry trace deliveries come from other addresses, and those addresses can change, so a rule for the two ranges won't match them. More generally, on Claude Platform on AWS and some other clouds and regions, some calls come from unlisted addresses that can change.